List API Keys and Retrieve API Key are examples of the Admin API endpoints on Claude Platform that organization admins can use to automate API key management. The Admin API reports a key's `status`: `"inactive"` for a disabled key and `"active"` for one that has been re-enabled. A deleted key still shows up in List API Keys, with `status: "archived"`. Admin API requests refuse the `anthropic-workspace-id` header, so it must be left out of calls to these endpoints.